Suppose none of the billing accounts linked to active organizations in a Claude for Government tenant holds a positive balance. Resolving that means arranging funding with Anthropic. Until at least one such account has a positive balance, the Readiness page in the tenant admin portal leaves a tenant-level check unfinished, and that check is called **Fund the billing account**.